**For the `priority` annotation on MCP resources, is 0 the top rank, like a P0 bug?**

It runs the other way. The `priority` annotation in the Model Context Protocol (MCP) specification version 2026-07-28 is an optional hint to clients, expressed as a number from 0.0 to 1.0, that indicates how important a resource is. A value of 1 means "most important", which makes the resource effectively required. A value of 0 means "least important", which makes it entirely optional. Values in between are valid too, such as `0.8` on a project README. Clients can use the number to prioritize which resources to include in context.